**Q: I run a support desk and I'm curious what a reviewer agent would even look for in drafted email replies. Is there a worked example somewhere?**

Anthropic uses a hypothetical support system to illustrate the generator-verifier pattern in its April 2026 article on multi-agent coordination patterns. The generator agent drafts a reply to a customer ticket using product documentation and ticket context. The verifier agent then runs three checks: accuracy against the knowledge base, tone against brand guidelines, and whether the reply addresses each issue the customer raised. A failed check goes back to the generator with feedback that names the exact problem, such as a feature misattributed to the wrong pricing tier or a ticket issue left unanswered.